Getting the AWS and Anthropic request IDs for a support case on Claude Platform on AWS means reading response headers. In Python, the beta `AnthropicAWS` client exposes them when the call goes through `with_raw_response`:

```python
from anthropic import AnthropicAWS

client = AnthropicAWS()

response = client.messages.with_raw_response.create(
    model="claude-opus-5-6",
    max_tokens=1024,
    messages=[{"role": "user", "content": "Hello!"}],
)

aws_id = response.headers.get("x-amzn-requestid")
anthropic_id = response.headers.get("request-id")
message = response.parse()
```

Here `aws_id` suits AWS support, `anthropic_id` suits Anthropic support, and `parse()` returns the message.